Before switching an agent to another Claude model, confirm that the target can still think after tool results. Claude Sonnet 4.6, 5, 5.5 and 5.6 can. So can Claude Opus 4.6, 4.7, 4.8, 5, 5.5 and 5.6; Claude Haiku 5.5; Claude Fable 5, 5.1 and 5.2; and Claude Mythos 5, 5.1, 5.2 and Mythos Preview. Claude Haiku 4.5 and Claude Opus 4.5 qualify only by way of a beta and extended thinking, which is deprecated. Together these are the models that support interleaved thinking on Claude Platform.